Claude Code is Anthropic's agentic coding tool that runs in the terminal and integrates with a development environment. In "Optimize code performance quickly," an article dated October 6, 2025, Anthropic recommends it for three kinds of performance work: issues that span multiple files, fixes that require coordinated changes across services, and improvements that need automated testing to verify them. The same article points to Claude.ai, the browser interface, for narrower jobs such as investigating one specific slow function.